**Worked example: finding low Claude API budgets in Python**

This Python function receives the headers of a Claude API response as a mapping. It reports every budget that has fallen below 10 percent, a threshold chosen for the example.

```python
PREFIXES = [
    "anthropic-ratelimit-requests",
    "anthropic-ratelimit-input-tokens",
    "anthropic-ratelimit-output-tokens",
    "anthropic-priority-input-tokens",
    "anthropic-priority-output-tokens",
]

def low_budgets(headers):
    low = {}
    for prefix in PREFIXES:
        limit = headers.get(f"{prefix}-limit")
        remaining = headers.get(f"{prefix}-remaining")
        if limit is None or remaining is None:
            continue
        if int(remaining) < 0.1 * int(limit):
            low[prefix] = headers.get(f"{prefix}-reset")
    return low
```

One loop serves all five prefixes because each has the same three suffixes. For `anthropic-ratelimit-requests`, `-limit` is the maximum number of requests within any rate limit period, and `-remaining` is the number left before rate limiting. For `anthropic-ratelimit-input-tokens` and `anthropic-ratelimit-output-tokens`, the same suffixes count input and output tokens. Remaining tokens are rounded to the nearest thousand, which makes a percentage threshold a better test than an exact count.

The `continue` branch matters for `anthropic-priority-input-tokens` and `anthropic-priority-output-tokens`. Those headers are for Priority Tier only. They report the maximum Priority Tier tokens, the remainder rounded to the nearest thousand, and the replenishment time.

Each value that the function stores comes from a `-reset` header. It is a timestamp in RFC 3339 format that marks when the limit is fully replenished, not a number of seconds.

For the wait after a 429, read `retry-after` instead. It gives the seconds to wait before retrying, and earlier retries might fail. The caller has to handle its absence, because not every 429 carries it and the spend-cap 429 never does.